After an app update, a help-desk technician gets tickets from a logistics team: the conversation that coordinates their project work now opens in a different permission mode than last week, though nobody changed it.

The cause is how Claude Desktop on third-party (3P) picks the starting mode of a project chat, the chat where Claude starts a thread for each piece of work. In version 19.56994.0 or later, a project chat starts in **Auto** when `autoModeEnabled` is `true` and the model can run Auto mode, unless the user has picked another mode for that chat. This also applies to project chats that users already have, which explains the tickets. Before that release, and wherever `autoModeEnabled` is `false` or unset, a project chat starts in **Manual**. A team member who prefers a different mode can pick one for that chat.